A coworking space's front-desk bot glues everything into one string: who the assistant is, which room-booking functions exist, and what the member typed. The Claude Messages API has a separate parameter for each. In the Anthropic Python SDK, a tool-enabled support call looks like this:

```python
from anthropic import Anthropic

client = Anthropic()
MODEL = "claude-opus-5-6"
max_tokens = 2048

response = client.messages.create(
    model=MODEL,
    system=IDENTITY,
    max_tokens=max_tokens,
    messages=messages,
    tools=TOOLS,
)
```

`IDENTITY` is the identity prompt, the string describing who the assistant is, and it goes in `system`. `TOOLS` is the list of client-side tool definitions, each with a `name`, `description` and `input_schema`, and it goes in `tools`. `messages` holds the conversation so far as user and assistant turns. The value 2048 is what Anthropic's customer support agent guide passes as `max_tokens`, both for the first call and for the follow-up after a tool result.